`Authentication failed` is the opaque message on the `401` `authentication_error` that the Claude API token exchange returns to an Azure managed identity when the Anthropic federation issuer still has its 1-hour default for maximum JWT lifetime. The message does not name the cause. Managed identity tokens from Microsoft Entra ID can be valid for as long as 24 hours, which is beyond what the default allows, so they are rejected. Set the issuer's `max_jwt_lifetime_seconds` to `86400` to resolve it, knowing that any leaked Entra token then remains exchangeable for longer.